For a real estate listings site, Priya has been assembling web requests to Claude by hand in TypeScript, writing out headers and digging through the JSON reply to find a property blurb.

The Anthropic TypeScript SDK, `@anthropic-ai/sdk`, replaces that with a client and one awaited method call to the Claude Messages API:

```typescript
import Anthropic from "@anthropic-ai/sdk";

const client = new Anthropic();

const message = await client.messages.create({
  model: "claude-opus-5-6",
  max_tokens: 1000,
  messages: [
    { role: "user", content: "Write a blurb for a two-bedroom loft near the river." }
  ]
});

for (const block of message.content) {
  if (block.type === "text") {
    console.log(block.text);
  }
}
```

All parameters go in one object, and `max_tokens` keeps its underscore in TypeScript. The reply's `content` holds blocks, so the loop checks that `block.type` equals `"text"` before logging `block.text`. The client picks up `ANTHROPIC_API_KEY` or an `ant auth login` sign-in automatically.